Before adopting any document tool, a software architect at a logistics firm asks one question: what kind of system was it designed to plug into? His team's internal tooling is built on the Model Context Protocol, and he is looking at a signature and file extension that he found in the Claude marketplace.

The extension is Lumin, and its listing addresses the point directly. It says the tools are "Designed for seamless integration" and that they "reduce friction and simplify how files, signatures, and collaboration flow through any Model Context Protocol–powered system." The stated scope is therefore any system powered by that protocol, which is the category his team's tooling belongs to. This is the listing's own claim about the design of Lumin's tools, and it names three things that flow through such a system: files, signatures and collaboration.